An integration written during the beta of Claude's Files API or Skills API keeps working without changes to its headers, with one consequence: it receives the old beta response shapes. What triggers those shapes is the continued presence of `files-api-2025-04-14` or `skills-2025-10-02` on the request. Neither header is required now that the two APIs are out of beta, though listing files by `scope_id` does need `managed-agents-2026-04-01`.